An online retailer lets Google upgrade its GKE cluster automatically, and Aisha, who looks after the agents that process supplier catalogues, asks whether an upgrade in busy hours could interrupt them.

For self-hosted Claude Managed Agents sandboxes, one upgrade needs care. They are managed through the Agent Sandbox API, and Google warns that sandboxes not yet moved from `v1alpha1` to `v1beta1` can stop working after an upgrade to GKE 1.36.3-gke.1767000 or later. That is also the version from which GKE serves both API versions.

Aisha therefore makes this upgrade herself, at a time when few sessions are running, and a GKE maintenance exclusion holds the cluster until then. Afterwards she runs:

```sh
kubectl api-versions | grep agents.x-k8s.io
```

As soon as both versions appear, she migrates each `cma-sandboxes` Helm release to `v1beta1`, which must be done before 1.37.2-gke.1325000 removes `v1alpha1`.